A homework-help site scans Claude's replies for phrases like "I can't help with" to detect declined questions. The Go code behind it misses some cases and wrongly flags others, and it tells the support team nothing about the cause.

The Claude API signals a refusal in structured form. In the Anthropic Go SDK, a refused request has `resp.StopReason` equal to `anthropic.StopReasonRefusal`, and in that case the response includes `StopDetails` with two readable fields, `Category` and `Explanation`.

```go
if resp.StopReason == anthropic.StopReasonRefusal {
    fmt.Println("Category:", resp.StopDetails.Category)
    fmt.Println("Explanation:", resp.StopDetails.Explanation)
}
```

Checking the stop reason replaces the phrase matching. The category lets the site group refusals by kind, and the explanation gives the support team something to read about each one.